# Code review: a script that dispatches Claude Code background sessions

The script under review starts three Claude Code background sessions, which are conversations that run without a terminal and appear in agent view (`claude agents`, research preview).

```bash
cd ~/work/fresh-checkout
claude --bg -p "run the test suite and fix any failures"
claude --agent code-revewer --bg "address review comments on PR 1234"
claude --continue --bg "finish the migration"
```

**Line 1: trust.** Nobody has trusted this directory yet. A person at a terminal would get the workspace trust dialog, where accepting starts the session and declining exits. A script can't display the dialog, so `claude --bg` exits with `Workspace not trusted`. Run `claude` there once by hand and accept the dialog.

**Line 2: drop `-p`.** Claude Code rejects `--bg` together with `-p` or `--print`, and no session gets created. `claude agents` attaches to an interactive session, which `--print` never starts. Pass the prompt positionally.

**Line 3: the agent name is misspelled.** Pairing `--agent` with `--bg` runs one of your defined subagents as the session's main agent. With an unknown name, Claude Code prints a `no agent named` warning yet still reports the session as backgrounded. The session then exits immediately with `--agent '<name>' not found`, so the backgrounded message doesn't prove that the launch worked.

**Line 4: this makes a copy.** `--bg` with `--continue` always starts a copy under a new ID. A bare `--resume`, or `--resume` with a name or file path, does the same. If a copy is intended, add `--fork-session`, which also suppresses the explanatory `note:` line.

The revised launch lines:

```bash
claude --bg "run the test suite and fix any failures"
claude --agent code-reviewer --bg "address review comments on PR 1234"
claude --continue --fork-session --bg "finish the migration"
```